**A skill upload refused for its contents in Claude Desktop on 3P**

When Claude Desktop on third-party (3P) won't save a skill that still holds its `.git` folder or a nested `.zip`, or that includes a non-UTF-8 file of an unknown kind, the cause is a rule that applies while skill scanning is on. The app version matters too. A `node_modules`, `dist`, or `.venv` folder, or any other version-control, build, or dependency folder, causes a refusal before 20.24353.0. Files ending in `.pyc`, `.pyo`, `.so`, or `.node` cause one before 20.10192.0. These are the file type limits of skill scanning, the app's check for malicious skills.